**Q: How does the progress bar widget in the `build-mcp-app` templates get its updates, and which fields does it look at?**

Everything arrives through `app.ontoolresult`, the widget's tool-result handler. In the progress (long-running) template of the `build-mcp-app` skill, from the `mcp-server-dev` plugin in anthropics/claude-plugins-official, that handler fires when the job completes, and intermediate updates come through the same handler if the server streams them. It parses a state with `progress`, `total`, an optional `message` and `done`. The bar's width follows `progress / total`, and a set `done` shows "Complete" with a full bar:

```js
app.ontoolresult = ({ content }) => {
  const state = JSON.parse(content[0].text);
  if (state.progress !== undefined) {
    label.textContent = state.message ?? `${state.progress}/${state.total}`;
    fill.style.width = `${(state.progress / state.total) * 100}%`;
  }
  if (state.done) {
    label.textContent = "Complete";
    fill.style.width = "100%";
  }
};
```